At a media company, all model traffic passes through an internal LLM gateway. A network engineer, Sofia, must make Claude Code send its requests to that address.

The company uses Claude Models on Google Cloud (Anthropic managed), the Anthropic-run Claude API reached through a Google Cloud project. Normally Claude Code (v2.1.307 or later) assembles the base URL from the project, location and workspace ID. The optional variable `ANTHROPIC_GOOGLE_CLOUD_BASE_URL` substitutes a different base URL, and a gateway address is one such use:

```json
{
  "env": {
    "CLAUDE_CODE_USE_ANTHROPIC_GOOGLE_CLOUD": "1",
    "ANTHROPIC_GOOGLE_CLOUD_BASE_URL": "https://gateway.example.com"
  }
}
```

Claude Code adds the API path itself, for instance `/v1/messages`, to the end of that URL, so Sofia supplies only the base. With this variable set, `ANTHROPIC_GOOGLE_CLOUD_WORKSPACE_ID` is no longer required.